Need to pause Inference hooks while working on a Claude Enterprise organization's AI security server, without losing access to the settings page? One switch does this. Checks and traffic to the server cease in roughly a minute, and any request already underway completes as previously configured. The control is **Enforce verdicts** on the Inference hooks settings page; turn it off, and turn it on again when ready.